After weeks of tuning, a senior developer at a travel startup has Claude Code working the way she wants. Teammates keep asking for her setup, and she has been sending files over chat with instructions on where to put them. Each copy has drifted a little from hers.

A plugin fits this need. In Claude Code, a setup you trust can be packaged as a plugin that the whole team can install, so she packages hers and her teammates install it instead of copying files by hand. The setup to package is one she already trusts. The Claude Academy course Claude Code in Action teaches plugin packaging under verifying and sharing, for developers moving from single prompts to team-wide workflows.